**When does an edit become visible to other sessions?**

Timing depends on where the Claude Managed Agents sandbox runs. With a live mount, an agent's edit to a memory store (beta, text documents shared across sessions) is persisted and kept in sync for every session using that store. A self-hosted sandbox holds only a local copy, and neither the store nor other sessions see the edit until the worker performs a sync. The edits in question are writes to a `read_write` mount, which are recorded as memory versions attributed to the session that made them.